Every Friday, a support lead named Marcus reads his document-answering bot's replies next to reference answers and ticks them off by hand. He wants the grading automated.

The end-to-end evaluation in the Claude Cookbook guide on retrieval augmented generation (RAG), published July 2, 2024, does this with Claude as the judge. Claude compares each Generated Answer with a Correct Answer and returns its reasoning plus a true or false verdict:

```xml
<content>
<explanation>The Generated Answer is correct. ...</explanation>
<is_correct>true</is_correct>
</content>
```

In the recorded run, Claude 3.5 Sonnet was the judge and Claude 3 Haiku wrote the answers. Grading the Basic RAG pipeline on 100 questions took about 8 minutes 45 seconds. Running the evaluations in full can hit rate limits depending on usage tier, so Marcus can consider skipping the full end-to-end evaluation when he needs to conserve tokens.